**Q: New here. People keep saying "context window" when they talk about Claude Code. Is that just my chat history?**

Your conversation is part of it, but it holds more than that. The context window determines how much material Claude can store and refer back to while you work in Claude Code. That material includes the conversation, the contents of files, the outputs of commands and more. A file that Claude reads or the output of a command it runs therefore takes up room alongside the messages you exchange. The window has a limit, and on reaching it Claude Code compacts the conversation by automatically removing or summarizing material.